**`customer_type` and `subscription_type` sound like duplicates. Can I drop one from my Claude Code Analytics API table?**

Keep both, since they are separate dimensions with different values. `customer_type` is the type of customer account and is either `api` or `subscription`. `subscription_type` is the subscription type reported with the usage: `enterprise`, `team`, or `null` when there is none. A record can therefore read `"customer_type": "api", "subscription_type": null`, so make the second column nullable.

Neither field widens what the report covers. Every record, whatever its values, describes usage authenticated against your Claude Console organization. Usage from someone signed in to Claude Code with a Claude subscription plan (Pro, Max, Team or Enterprise) is attributed to their claude.ai organization and isn't returned by this API.